**Pending, accepted, expired or deleted invites**

An invitation to join an organization through the Claude API is in one of four states, written as `pending`, `accepted`, `expired` and `deleted`. The state is stored in the invite object's `status` field. The sample reply for Create Invite (POST `/v1/organizations/invites`) has `"status": "pending"`. While a pending invite exists for an email address, another Create Invite call for that address returns HTTP 400 with the error code `invite_already_exists`, and the message names the existing invite.